Moving clouds is on the roadmap for a fitness-plan builder. It calls the Claude API today, with the SDK resending declined requests to backup models, and the team is weighing Google Cloud against AWS. Their question is whether the resending is offered wherever they land.

The feature in question is client-side fallback, SDK middleware that retries a refused request on models the developer lists. It is available in beta on each of these platforms:

- Claude API
- Amazon Bedrock
- Amazon Bedrock (bedrock-runtime)
- Claude Platform on AWS
- Claude Models on Google Cloud (Anthropic managed)
- Claude Models on Google Cloud (Google managed)
- Microsoft Foundry

Both Google Cloud options and all three AWS options are covered, so availability doesn't separate the candidates. The status doesn't either: client-side fallback is beta on all seven, including the Claude API that the team already uses.